**Q: Wrong brand got added to QuickDesign Spy Brands. How do I undo it?**

By hand, until a `spy remove` command ships in the QuickDesign CLI. Take the brand's UUID from the earlier `quickdesign spy add` output and put it into this SQL, which deletes the brand's ads and then the brand row from the competitor ad library:

```sql
DELETE FROM spy_brand_ads WHERE brand_id = '<uuid>'; DELETE FROM spy_brands WHERE id = '<uuid>';
```

Run it in Supabase Studio's SQL Editor. If you are working with Claude, the QuickDesign skill has it send you this SQL to run yourself, because the project's CLAUDE.md forbids agents from touching the live database.